**Design note: what a Claude Code session records and when it ends**

Four Claude Code environment variables affect a session's output trail and lifetime. They are independent, and each answers a different design question.

*Metrics and logs.* OpenTelemetry (OTel) data collection for metrics and logging begins with `CLAUDE_CODE_ENABLE_TELEMETRY=1`, which must be in place before OTel exporters are configured. Three locations are valid: the shell, user settings and managed settings. A copy in project or local settings is ignored, so a repository's own settings cannot carry it. In user settings (`~/.claude/settings.json`) it looks like this:

```json
{
  "env": {
    "CLAUDE_CODE_ENABLE_TELEMETRY": "1"
  }
}
```

*The `/share` report.* The `/share` command sends a report to Anthropic. From Claude Code v2.1.299, `CLAUDE_CODE_ENABLE_SHARE_BUNDLE=1` redirects it: the report is saved, together with the whole session transcript, to a local archive under `~/.claude/feedback-bundles/`. Organization policy ranks higher. Where policy turns off `/share`, this variable can't bring it back.

*Nested sessions.* An interactive session may be started inside another Claude Code session. To have that inner session and its prompt history saved as usual, set `CLAUDE_CODE_FORCE_SESSION_PERSISTENCE=1`.

*Automatic exit.* Automated workflows and scripts that use SDK mode benefit from a process that finishes on its own. `CLAUDE_CODE_EXIT_AFTER_STOP_DELAY` gives the wait between the query loop going idle and Claude Code exiting. The unit is milliseconds, so a value of `10000` means ten seconds, while `10` would mean ten milliseconds.